**Saving an effort level from code in the TypeScript Claude Agent SDK**

To save an effort level for a session's current model from code, with the same result as running the `/effort` command, a TypeScript Claude Agent SDK app calls `updateSettings()` with an `effortLevel` value. The source to name in that call is `'userSettings'`, which version 0.3.277 introduced. No other setting can be written through `'userSettings'`, because it takes `effortLevel` alone.